**The `ant` CLI with Okta: a file to keep current**

The `ant` CLI takes its identity token for Workload Identity Federation from the file named by `ANTHROPIC_IDENTITY_TOKEN_FILE`. It rereads the file on each exchange, meaning each time an Okta JWT is traded for a Claude API access token. Whatever the file holds at that moment is what gets exchanged. For long-running shells, refresh the file on a timer so that it contains a recent token from Okta.